**`schema.ts`: the MCP TypeScript schema**

The TypeScript schema at `schema/2026-07-28/schema.ts` in the modelcontextprotocol/specification GitHub repository defines the full Model Context Protocol (MCP) for version 2026-07-28. It is the source of truth for all protocol messages and structures. A JSON Schema version, `schema/2026-07-28/schema.json`, also exists. That file is automatically generated from the TypeScript schema and is intended for use with various kinds of automated tooling.